A full-conversation cache write shows up on the Claude API as `cache_creation_input_tokens` close to the whole conversation's size. Seen on every request, it has two kinds of cause. Either the prefix is being rewritten upstream of the cache breakpoint, or the reason is one that payload diffing and cache diagnostics (an opt-in server-side comparison, where the platform has it) cannot localize. The latter kind has two cases: thinking enabled on a model that strips prior-turn thinking blocks, and a turn appending more than 20 positions, beyond the 20-block lookback. Rule both out first from the model and the turn shape.